The chief financial officer of an acquiring company wants to know whether the target's largest customer contracts can be ended early. She needs an answer drawn from the papers in this particular deal, not from general knowledge, and she wants to check it against the files herself.

"Ask Link" is the AI tool meant for this in the Intralinks DealCentre AI MCP server, a connector on the Claude marketplace that links Claude to a user's DealCentre AI deals. It takes natural-language questions, so she can phrase hers in plain words. It answers using only the deal's own documents as source material. Its answers include citations back to the underlying files, which tell her where to look in order to verify each point.